An alert rule needs a number. A site reliability engineer at an esports coaching platform wants to be paged whenever an unexpected party assumes the IAM roles that let Anthropic reach the company's Amazon S3 bucket, and he must decide which account counts as expected.

Those roles were created by the S3 setup for Enterprise Frontier Safeguards (EFS), a beta feature of Claude Platform. Every `AssumeRole` call into them should come from the Anthropic AWS account that the company's setup file named. Setup files from the Claude Console name account `804820989669`.

He confirms the account in his own setup file, then compares it with the calls in AWS CloudTrail **Event history** in `us-east-2`, which is the region to check wherever the bucket sits. If a call comes from any other account, he contacts the Anthropic account team.